An owner whose preferred tool is missing from the growth briefing's connector list, or is not yet connected, can still bring it in. The route is `build-connector`, which checks the connector directory, turns to Zapier if the tool is not there, and does not hand-build against a raw API. A tool added this way becomes one more optional connector and stays subject to the existing approval gates. Anthropic's Small Business plugin has its marketing-monday skill tell Claude to make this offer, treating its listed connectors as tested paths rather than limits.